**JIT and SCIM provisioning and seat types on a Claude Team plan**

JIT and SCIM provisioning, which add users to a Claude Team plan organization, automatically give each new user the highest-available seat type at the time they are added. Admins and above can change the seat type manually afterward in Organization settings > Members. Enabling group mappings with JIT or SCIM provisions users directly to a specific seat type, Standard or Premium.